# How to Keep One Voice Across a Multi-Segment Video with the QuickDesign CLI

QuickDesign's skill for Claude, published in the anthropics/claude-plugins-community repository, includes a reference file named `voice-continuity.md`. It sets out four steps for making a UGC (user-generated-content style) video whose segments all sound like one speaker, using Seedance 2.0 R2V (reference-to-video).

**1. Generate segment 1 normally.** Run a standard Seedance R2V generation with native audio. Put the script in the prompt as quoted speech and leave `--generate-audio` on, which is its default. This clip establishes the voice.

**2. Extract its audio.**

```bash
quickdesign video extract-audio seg1.mp4 -o seg1-audio.mp3
# OR raw ffmpeg fallback:
# ffmpeg -y -i seg1.mp4 -vn -acodec libmp3lame -q:a 2 seg1-audio.mp3
```

The CLI uploads the file automatically when `--reference-audio` receives a local path.

**3. Generate segments 2 through N with that audio as the reference.**

```bash
quickdesign video generate \
  --provider seedance \
  --reference-image <same-or-different-image> \
  --reference-audio ~/path/to/seg1-audio.mp3 \
  -p "<scene + 'The person says: \"...\"' + no-music + no-subs + 9:16>" \
  --duration 12 --resolution 1080p --aspect-ratio 9:16 \
  --wait -o segN.mp4
```

The image may be the same one or a different one. Each prompt carries the scene, that segment's own quoted line, and the no-music, no-subtitles and 9:16 instructions. Seedance 2.0 R2V produces native audio for the segment while matching the voice character of the reference.

**4. Join the segments** with `quickdesign video concat`, or with `ffmpeg -c copy`. Every clip is a fresh Seedance R2V output, so codec, resolution and audio parameters are the same across all of them.